Step 7 of the early reachability audit, in the attack-surface-analysis skill of the Claude Security plugin for Claude Code, validates findings adversarially. Every finding (unintended-early items, state-ordering gaps, and boundary bookkeeping defects) goes to a clean agent, which receives the claim and its coordinates but never the auditor's trace or notes. Only confirmed findings enter the report and the counts, while refuted and unresolved items are recorded separately. Inventory items that are not findings keep their recorded traces, and the clean agent's time goes to the findings.